One minute is the pause to take when a Messages API request on Claude Platform fails with a 503 error while the workspace's move to your Amazon S3 bucket is still taking effect; that error carries `storage_not_ready`. A different delay applies when creating a workspace with the bucket already attached through the Claude Admin API: read the number of seconds from the `Retry-After` header, wait that long, and send the request again, since no workspace was made. That case is `authorization_check_unavailable`. Both come with customer-owned storage in Enterprise Frontier Safeguards, currently in beta.